**Alternative to `-y` for Claude Code plugin installs?**

Use `--accept-command <sha256>`, which Claude Code 2.1.271 added to both `claude plugin install` and `claude plugin update`. It works in two steps. First you run the install or update with `--json`, which displays a command. Then you run it again with `--accept-command <sha256>` in place of `-y`. The flag accepts exactly the command that the earlier `--json` run displayed, so your acceptance is tied to the specific command you saw.

```bash
claude plugin install --accept-command <sha256>
claude plugin update --accept-command <sha256>
```

These lines show only the flag's form on each subcommand; the plugin being installed or updated is omitted.